The `sampling` capability of a Model Context Protocol (MCP) client can carry sub-capabilities inside `_meta.io.modelcontextprotocol/clientCapabilities`. The `tools` key declares support for tool use during sampling, and the `context` key declares support for context inclusion, which is deprecated. Sampling, the feature for server-requested model generations, is itself deprecated as of protocol version `2026-07-28`.

With tool use support:

```json
{
  "_meta": {
    "io.modelcontextprotocol/clientCapabilities": {
      "sampling": {
        "tools": {}
      }
    }
  }
}
```

With context inclusion support (deprecated):

```json
{
  "_meta": {
    "io.modelcontextprotocol/clientCapabilities": {
      "sampling": {
        "context": {}
      }
    }
  }
}
```